Parallel requests are the wrong approach for setting one plugin's installation preference for, say, the organization and three groups in the Claude Enterprise Plugins API. Writes that concern the same plugin should go out singly, since the server handles simultaneous ones in sequence and may leave some unapplied. A write turned away like this can be sent again safely after a pause of a second or two. It is recognizable by status `503` together with the response header `x-should-retry: true`.